A trivia app generates current-events questions with Claude Sonnet 4.6, and editors want a rule for which months the model can cover unaided. The developer finds two different dates attached to the model and is unsure which one to build around.

Claude Sonnet 4.6 (`claude-sonnet-4-6`) has a reliable knowledge cutoff of August 2025 and a training data cutoff of January 2026. The reliable knowledge cutoff is the date through which the model's knowledge is most extensive and reliable, which makes August 2025 the boundary the editors want.

Training data for Claude Sonnet 4.6 extends to January 2026, but the months after August 2025 fall outside that most reliable range. For questions about later events, the app can include the source articles in the prompt. Claude Sonnet 5.6 has a later reliable knowledge cutoff, October 2026.